**Q: My unit test asserts that the status is `"canceled"` right after I cancel a Claude Message Batch in Python, and it fails. What value should I expect?**

Expect `"canceling"`. In the Anthropic Python SDK, `client.messages.batches.cancel()` returns a batch object, and that object's `processing_status` reads `"canceling"`. Anthropic's example passes just one argument, the batch ID:

```python
cancelled = client.messages.batches.cancel(message_batch.id)
print(f"Status: {cancelled.processing_status}")  # "canceling"
```

The word `"canceled"` does exist in the Message Batches API, but in a different place. It is one of the values of `result.result.type` on an individual result from `client.messages.batches.results()`, alongside `"succeeded"`, `"errored"` and `"expired"`. Change the assertion on the returned batch to `cancelled.processing_status == "canceling"`.